To choose which Artifact the Compliance API downloads, put that Artifact's tagged ID, a string that looks like `cart_abc123`, in the URL between `artifacts/` and `/content`. That position is the path parameter named `artifact_id`, and the Download Code Artifact Content endpoint has no other path parameter. In the command below, the shell variable `$ARTIFACT_ID` supplies the value.

```bash
curl https://api.anthropic.com/v1/compliance/apps/code/artifacts/$ARTIFACT_ID/content \
    -H 'anthropic-version: 2026-10-21' \
    -H "Authorization: Bearer $ANTHROPIC_COMPLIANCE_API_KEY"
```